**Our multi-step planner on Claude is running short of room, and old `thinking` blocks take up part of it. Is clearing them free of downsides?**

There is a cost to weigh. The `clear_thinking_20251015` strategy of context editing on the Claude API manages `thinking` blocks from earlier assistant turns, and it lets you choose where to sit between two goals. Clearing those blocks more aggressively saves context space. Keeping more of them maintains reasoning continuity from one turn to the next.

For a planner, decide how much later steps depend on earlier reasoning, then set the strategy's `keep` parameter accordingly. Caching is affected too: clearing thinking blocks invalidates the prompt cache at the point of clearing, while kept blocks preserve it. The feature is in beta and needs the header `context-management-2025-06-27`.